**Q: I'm wiring up an out-of-office toggle for Zoom Mail. My guess is that one settings path handles both reading and changing it. Am I on the right track?**

You are. The Zoom Mail API calls it the vacation response setting, and a single path serves both actions, according to the Mail reference in the partner-built Zoom plugin for Claude (Anthropic's knowledge-work-plugins repository):

```
GET /emails/mailboxes/{email}/settings/vacation
PUT /emails/mailboxes/{email}/settings/vacation
```

GET reads the setting, with the operation ID `get_mail_vacation_response_setting`. PUT updates it, with the operation ID `update_mailbox_vacation_response_setting`. Copy the IDs carefully, since the first says `mail` and the second says `mailbox`. These are the two operations under the Settings tag.